Enterprise Frontier Safeguards (EFS, in beta) and Enterprise Data Controls each grant an organization access to customer-managed keys (CMEK) on Claude Platform. A CMEK is a key you hold in your own key management service, which Anthropic uses to encrypt your data. The access is a prerequisite at the organization level, needed before any key is attached. With EFS, follow the "Get access" steps of EFS setup on Claude Platform. Without EFS, contact your Anthropic account team about CMEK access, or apply for Enterprise Data Controls.